**An old token still in use minutes after rotation**

A team lead rotates an API token in her cloud provider's secret store, tests right away from a Claude Code session, and finds the previous token is still being sent. She also wonders whether she needs a job that copies secrets onto the proxy's machine.

The self-hosted Agent Proxy reads AWS Secrets Manager on AWS and Google Cloud Secret Manager on Google Cloud by itself. Only another secret manager needs a root script on the VM that copies each secret into a file.

The delay comes from caching, since the proxy reuses each value from either manager for 5 minutes. On AWS, a rotated or revoked value can stay in use for up to 5 minutes. On Google Cloud, a new version behind `latest` takes effect, and a disabled one stops, within 5 minutes. She should wait 5 minutes before testing.